Eno.vn is a plugin in the Claude plugin marketplace that connects Claude Code to eno.vn, a marketplace in Vietnam. According to its listing, the plugin covers three broad activities: searching the eno.vn marketplace, answering the user's chats and offers, and running an eno.vn shop. All of these are done from inside Claude Code.